To survive outages, an oncology care-plan tool adds a fallback: if its direct Claude API call fails, the same patient record is retried through Amazon Bedrock. The team assumes that its agreement with Anthropic follows Claude wherever it runs.

It does not. HIPAA readiness, Anthropic's arrangement for protected health information (PHI) under a Business Associate Agreement (BAA), excludes partner-operated platforms. Those are Amazon Bedrock and Claude Models on Google Cloud (Google managed), where the cloud provider is the data processor. Before PHI takes that fallback path, the team must consult the platform's own compliance documentation.

Similar names hide a different status. On Claude Platform on AWS and Claude Models on Google Cloud (Anthropic managed), Anthropic is the data processor, and HIPAA readiness applies to the eligible features each one supports, subject to that platform's requirements and setup.